After a month of trials on a disposable test box, a marina's berth-booking agent is ready for real reservations. The developer needs a checklist and wants to know who owns each item.

The computer toolset, in beta in the Claude Python and TypeScript SDKs, calls for five steps on anything but a throwaway machine:

1. Isolate the desktop in a container or VM per session.
2. Gate actions that have real effects with `confirm`, the approval callable.
3. Keep terminals, run dialogs, and launchers away unless the task needs one.
4. Refuse input the desktop shouldn't honor with `ToolError`.
5. Treat whatever appears on screen as untrusted.

Only the second is applied by the SDK, and it works through the callable the developer passes. The other four fall to the driver and the deployment. The computer use tool's security considerations apply on top of these.